Diego wrote most of the porting rules for his company's mapping library. He wants to see what happens when someone applies them literally, and especially where they say nothing, without any trial code landing in the main branch.

That role belongs to Translator A in the bakeoff run by the stress-test prompt of Anthropic's Claude Code Migration Kit, `prompts/03-stress-test.md`. The bakeoff uses dual translators, two agents in separate contexts and separate workspaces. Translator A works in a throwaway worktree on a branch that never merges.

It follows the rulebook to the letter and cites the rule behind every nontrivial choice. Where the rulebook is silent, Translator A flags the silence inline rather than inventing policy. Diego's gaps therefore show up as marked spots in the trial translation instead of being covered by an agent's guess.